The choices offered to a workspace under **Sealed Safety Data storage** and **Safety Case and Transcript storage** are buckets you have already connected in the Claude Console. An admin preparing a workspace for Enterprise Frontier Safeguards (EFS), a beta offering, therefore begins on the Data retention page by connecting the bucket under **Storage destinations**, and selects it for the workspace afterward. A bucket connected in that way is termed a storage destination.